**Plan: allow `example.com` for web fetch, then block `private.example.com` in the same tool entry. Will that work? We may also port this to Managed Agents.**

Not in that form. Claude's web fetch tool has two domain filters, `allowed_domains` (fetch only from these) and `blocked_domains` (never fetch from these), and a single tool definition can't combine them. Choose one, as in this Messages API entry:

```json
{
  "type": "web_fetch_20250910",
  "name": "web_fetch",
  "blocked_domains": ["private.example.com"]
}
```

A URL stopped by domain filtering produces the `url_not_allowed` error code.

For the port: on Claude Managed Agents, web fetch is on by default in the agent toolset, and you set the domain fields on that toolset's `web_fetch` entry. The same entry also accepts `max_content_tokens` for limiting fetched text.